**Code review: a Python batch moderation call to the Claude API**

The function under review sends a group of user comments to Claude and returns those that violate a policy. Its prompt string, `assessment_prompt`, is built earlier in the function. The submitted lines were:

```python
response = client.messages.create(
    model="claude-haiku-4-5-20251001",
    max_tokens=200,
    messages=[{"role": "user", "content": assessment_prompt}],
)
assessment = json.loads(response.content)
```

**Call structure: approved.** One `client.messages.create` call handles the entire batch, and the prompt carries both the messages to evaluate and the unsafe content categories. This matches Anthropic's `batch_moderate_messages(messages, unsafe_categories)` example.

**Model: approved.** That example also uses `claude-haiku-4-5-20251001`, with Haiku chosen to keep costs lower.

**Token limit: change requested.** The value 200 is what Anthropic's single-message example, `moderate_message_with_definitions`, uses. A batch reply can list several violations, each with its own explanation, so it might need more room. The batch example uses 2048. Whatever value is chosen, the model has its own ceiling on output tokens.

**Parsing: change requested.** The `response.content` field holds content blocks, and the JSON string sits inside a text block. Select the first block whose type is `"text"` and load its `text` field.

The revised lines are:

```python
response = client.messages.create(
    model="claude-haiku-4-5-20251001",
    max_tokens=2048,
    messages=[{"role": "user", "content": assessment_prompt}],
)
text_block = next(block for block in response.content if block.type == "text")
assessment = json.loads(text_block.text)
return assessment
```